**One checkbox for two different answers**

A podcast ad-booking startup keeps a spreadsheet of the Claude features in its product, with a single yes/no column headed "data terms." The newest feature has Claude fill in sponsors' web forms, and the developer adding that row finds that one checkbox can't describe it.

That feature is the browser use tool (`browser_toolset_20260801`), which lets Claude act on webpages in a browser that the application runs. Its two statuses point in opposite directions. For zero data retention (ZDR), the tool is eligible, with restrictions that apply to Covered Models. For HIPAA, it is not eligible, because it is not covered under HIPAA readiness. The spreadsheet therefore needs two columns: "ZDR: eligible, Covered Models restrictions apply" and "HIPAA: not eligible." Requests that include the tool are not blocked despite the second entry.